**An approval rule that stopped covering a second server**

Priya's team connects Claude Code to two MCP (Model Context Protocol) servers, named `a` and `a__b`. One permission rule used to approve tools from both. After an update, that rule no longer covered the second server.

Claude Code 2.1.299 (October 14, 2026) changed MCP allow rules to reach only the server they name. The rule `mcp__a` no longer allows a server named `a__b` or `a_`. Priya needs a rule for each server, written as `mcp__<server>__*` with the server's whole normalized name:

```text
mcp__a__*
mcp__a__b__*
```

The same release changed agent `tools:` lists, which now take only the named MCP server's tools. A server whose name contains `__` is listed there as `mcp__<whole name>__*`, so an agent that needs Priya's second server lists `mcp__a__b__*`.